When should a retry loop quit? A developer at an event-ticketing startup asks this after the upload of a seating-plan plugin stalled, was sent again, and stalled with the same error.

In Claude Platform's Plugins API, the error `registration_pending` means the files were stored but their skills were not fully registered with claude.ai. After the first occurrence, you upload the same files again whatever the `x-should-retry` header says. The header decides the next step only when that second upload also returns `registration_pending`:

- **`true`:** The server treats the failure as temporary. Wait for the time in `retry-after`, then upload again. Every upload stores another version, and a single version cannot be deleted, so stop at a limit you set yourself.
- **`false`:** Stop uploading, and contact support with the `request_id`.